A school library runs a cataloguing agent against an MCP server for its book database. Looking up titles is harmless, but the librarian wants a say before any record is removed. The developer considered splitting the server in two.

Claude Managed Agents (beta, header `managed-agents-2026-04-01`) makes the split unnecessary. A toolset entry accepts a `configs` array, and each entry pairs a tool `name` with its own `permission_policy`, which overrides `default_config.permission_policy` for that tool. This works on the agent toolset and on MCP toolsets. For MCP, `name` is the tool name that the server reports, here `remove_record`:

```python
tools = [
    {
        "type": "mcp_toolset",
        "mcp_server_name": "catalog",
        "default_config": {"permission_policy": {"type": "always_allow"}},
        "configs": [
            {"name": "remove_record", "permission_policy": {"type": "always_ask"}},
        ],
    },
]
```

In this Python example, `catalog` must match the `name` of a server in `mcp_servers`. Use `always_allow` only for an MCP server that you trust.